A rejected token exchange tells the calling workload very little. Under Workload Identity Federation for the Claude API, a Google Cloud service that submits its identity token to `POST /v1/oauth/token` may get back only status `401`, the error `authentication_error` and the message `Authentication failed`. The actual deny reason is available elsewhere, in the Claude Console. Open the authentication history page, located at `platform.claude.com/keys/workload-identity?tab=history`, to see it.